**Two Zoom meetings at once with the Meeting SDK: what setups actually work?**

The meeting-sdk reference on multiple meetings in the Zoom plugin, a partner-built Claude plugin in anthropics/knowledge-work-plugins, lists three options that usually work. The first is two devices, which it calls the simplest operationally. The second is two separate processes, which applies to desktop apps. The third is two separate browser profiles or containers, which applies to the web and carries a condition: the environment has to support it. These options follow from the constraint the reference describes, that in most SDK/client integrations a single Zoom Meeting SDK client instance is designed around one active meeting session at a time.